`anthropic-managed-agents-session-id` holds the ID of the session that a model call serves. `anthropic-managed-agents-agent-id` holds the ID of that session's agent, and `anthropic-managed-agents-environment-id` holds the ID of its environment. A self-hosted Claude Managed Agents server adds up to three of these headers to each model call when the Claude API is its inference provider, and no setting turns them off. Anthropic can attribute usage with them. The server generates the IDs, which contain no name or content but encode their creation time.